A tax bracket table made up from memory is indistinguishable on the page from a genuine one, so guessing current-year tax figures is forbidden. Two routes remain open to Claude. The first is fetching the number from IRS.gov or a published IRS revenue procedure and recording both its origin and the fetch date. The second, used when no such fetch is possible, is asking the owner. Anthropic's Small Business plugin lays down this rule in its tax-season-organizer skill.